**The host is definitely allowed for this Slack channel, yet Claude Tag's command still gets refused. Allowed means allowed, right?**

Not always. For commands Claude runs in the sandbox, a blocked domain can refuse a request to a host that's otherwise allowed. Check the bundles (groups of access items) that apply to the channel. To see which ones do, open the channel from the **Channels** tab under **Claude's access** at `claude.ai/admin-settings/claude-tag`. On each bundle's page, look under **What's in it** for an entry with the **Blocked** badge. Open that entry's menu and select **Edit** or **Remove**. Run the request again in a new thread to confirm that it now goes through.